**How to Start a Job Search with Recruiter BFF**

Recruiter BFF is a free plugin for job seekers in the Claude marketplace on claude.com, and its listing says that the work is stored in plain files you own. Three of its skills, the named components that respond to particular requests, handle setting up a search and keeping it running. The steps below follow the listing's descriptions of those skills.

**Step 1: Set up the search.** Say "set up my job search" or "help me start a job search." Requests like these call for the job-search-setup skill, which begins from your resume. It builds the searches that every other Recruiter BFF skill reuses, which makes it the natural place to begin.

**Step 2: Scan for openings.** The find-jobs skill runs a scan on demand. It looks through your saved searches, company job site searches and your watchlist, filters what it finds against what you want, and shows you the matches.

**Step 3: Add reminders and a schedule.** Phrases such as "remind me," "check in with me on Mondays," or "set up reminders" bring in the job-search-automation skill. It sets up reminders and scheduled scans. If you are wondering about going further, the same skill explains what a fully automatic job search would take.